A product analyst counts which slash commands people use in her company's internal agent, built with the TypeScript Agent SDK. Her count for `/reload-plugins` stays at zero, and the team's home-grown commands never show up under their own names.

She is reading `local_command` on the success `SDKResultMessage`, which names a command that completed a turn without entering the agent loop (Agent SDK v0.3.268 or later). The name is folded to lowercase letters and underscores, so `/reload-plugins` reports `reload_plugins`. A command that an MCP server provides reports `mcp`, and so does the built-in `/mcp`. A command you defined yourself reports `custom`.

```typescript
const labels: Record<string, string> = {
  reload_plugins: "/reload-plugins",
  mcp: "/mcp or an MCP server's command",
  custom: "a command we defined",
};
```

Matching on these reported values fixes her counts, though the field can't separate one custom command from another.